**Two decisions to make before handing work to an AI**

Before an AI sees a scientist's work, two things are worth settling: how the collaboration will go, and which data the scientist is comfortable sharing. The second decision takes the form of personal rules for what gets shared. This advice comes from the Claude Academy course "AI Fluency for Scientists (beta)", in the section titled "Lay the groundwork".